Before a script in GitHub Actions can reach the Claude API by Workload Identity Federation, GitHub's signed OIDC token has to be in the file that `ANTHROPIC_IDENTITY_TOKEN_FILE` points to. An earlier step calls the runner's request URL with the request token as bearer credential and extracts `.value` with `jq`:

```bash
curl -sS -H "Authorization: Bearer $ACTIONS_ID_TOKEN_REQUEST_TOKEN" "$ACTIONS_ID_TOKEN_REQUEST_URL&audience=https://api.anthropic.com" | jq -r .value > "$ANTHROPIC_IDENTITY_TOKEN_FILE"
```

GitHub issues the token only to jobs that explicitly request it, so the workflow's `permissions` block lists `id-token: write` together with `contents: read`.